While writing a Terraform check, a security reviewer needs to know what forms the execution rule for a Claude Managed Agents tool can take, and whether each form has further settings that he must inspect.

He is reading the agent through `anthropic_beta_agent`, a data source of the Anthropic Terraform provider (public beta). Under `tools.agent_toolset_20260401.configs`, the `glob`, `grep`, `read` and `web_fetch` entries each have a `permission_policy`, the permission policy for tool execution. In all four, that object has three read-only attributes:

- `always_allow`
- `always_ask`
- `auto`

The nested schema of each one lists no fields of its own. A path such as `tools.agent_toolset_20260401.configs.glob.permission_policy.always_ask` therefore ends there, with nothing documented beneath it. His check needs to cover the same three names for each of the four tools.